# Troubleshooting gcloud steps for Claude Models on Google Cloud (Anthropic managed)

**You signed in to gcloud, but aren't sure that the SDK client has credentials.** Setup involves two separate sign-ins. The gcloud CLI has its own login, made with `gcloud auth login` or `gcloud init`. The SDK client uses a different one, Application Default Credentials (ADC), as the source of its Google access token. For local development, sign in to ADC and then confirm that it works:

```bash
gcloud auth application-default login
gcloud auth application-default print-access-token
```

**You can't run the role grant.** Whichever identity calls Claude needs `roles/claude.user` on the Google Cloud project, and this command grants it (substitute your project ID and Google account):

```bash
gcloud projects add-iam-policy-binding \
  my-project-id \
  --member="user:you@example.com" \
  --role="roles/claude.user"
```

The command has two requirements. First, it depends on the gcloud CLI's own login, so a freshly installed CLI must be signed in with `gcloud auth login` or `gcloud init`. Second, your account must be allowed to change the project's IAM policy. When it isn't, have an admin run the command for your account.

**You don't know which project gcloud is using.** Print the current value, and set it if it is wrong:

```bash
gcloud config get-value project
gcloud config set project my-project-id
```

Setting the project is the first of the developer access steps. The role grant comes second and the ADC sign-in third.